A circuit design tutor raises Claude's reasoning allowance a little each time a student says an answer was wrong. The chat history never changes, but the usage numbers show that it stops being reused after every adjustment.

The cause is how thinking interacts with prompt caching on the Claude API. Prompt caching depends on a matching prefix, and the thinking configuration is rendered into the prompt. That configuration covers the thinking mode and, in extended mode, `budget_tokens`. Changing either always invalidates the cached message blocks, on any model. Whether the tools and system caches are lost too is model-specific: they are invalidated only on models that render the configuration ahead of them. The tutor keeps its cache by choosing one mode and one `budget_tokens` value for a session and leaving them alone.